Mei-Ling has three browser tabs open comparing ways to run a Model Context Protocol (MCP) server for her design studio's asset library. She can't decide between hosting it, shipping it to each designer's laptop, or just running it on her own machine for now.

The `build-mcp-server` skill in the `mcp-server-dev` plugin makes this recommendation for her. After a short discovery phase of questions, it picks one of four deployment paths and scaffolds the server to match:

- remote Streamable HTTP, the default for anything wrapping a cloud API
- MCP apps, which add interactive widgets rendered in chat
- MCP Bundles (MCPB), which package a local server with its runtime
- local stdio, for prototyping

Mei-Ling asks her coding agent, with the skills installed, to help build the server, answers its questions, and receives the path that fits along with the scaffold.